Halfway through a seating-chart job, a wedding planning app's agent begins emailing vendors the wrong guest counts. The developer has seconds to pick a first move, and the Google Cloud permissions page is already open.

Close that page. The agent runs on Claude Managed Agents (beta) through Claude Models on Google Cloud (Anthropic managed), where revoking Google Cloud access does not stop a running session. The first step is to send the session a `user.interrupt` event, by itself.

The interrupt stops the model response immediately. Two limits apply. A tool call that is already running can complete first, so one more email may still go out. An interrupt also does not undo what the agent already did or sent, so the vendors who received bad numbers need corrections. The session goes `idle`, unless a workflow run keeps it `running`, and resumes on the next message.